Obvious patterns in a codebase get captured when Claude Code generates a CLAUDE.md project context file automatically, but details particular to a team's workflow may be left out. For that reason Anthropic's guide of November 25, 2025 treats the generated file as a first draft that needs review and adjustment to match how the team really works. The caution applies to the output of the `/init` command.